A museum's media assistant is preparing three videos for release: a reel assembled at 1080p for a platform that prefers 4K masters, an older low-resolution clip, and an explainer whose frames are dense with text. He wonders which of them justify a resolution boost.

All three match the cases in which the QuickDesign skill recommends its Topaz upscaling model, `topaz-video-upscale`. The first case is a final concatenated video, meaning the joined-together segments, whose resolution is too low for the delivery channel; the skill's own example is a 1080p reel going to a platform that prefers 4K masters. The second is older or lower-resolution source footage that needs cleaning up before it is published. The third is footage with text-heavy or detail-heavy frames that need extra crispness.